Someone in a scaling organization has to work out implementation best practices so that functions stay consistent and share knowledge, help users who run into technical problems, and try new AI use cases in a systematic way. Anthropic assigns this work to specialized teams whose purpose is to sustain and expand AI capabilities. Its Enterprise AI Transformation Guide calls these teams centers of excellence.